**Q: Java dev. My Python colleague says the Claude SDK "just works" after a CLI login with no credentials in code. Same for me?**

Nearly the same. After `ant auth login`, the `ant` CLI stores an access token on your computer, and both the Claude SDKs and the CLI find it on their own. A client created with no arguments uses the token, which is what your colleague sees. In the Java SDK, you create the client with `fromEnv()` to get that behavior.

Other credentials can take priority. If `ANTHROPIC_API_KEY` is set, the SDK and the CLI use it and don't look for a CLI sign-in. A credential that your code passes to the SDK comes before that variable.